# Following the Data Through One Claude Managed Agents Session

Consider an agent on Claude Managed Agents (beta) that is asked to reformat a set of uploaded log files. The session, which is the running agent instance doing this task, uses an Anthropic-managed cloud sandbox. Tracing it from start to finish shows what is stored and who removes it.

**While the agent works.** Claude locates the logs with glob, searches their contents with grep, and opens them with read. It creates a conversion script with write, corrects it with edit, and runs it through Bash, the tool for shell commands. All of these built-in tools operate in the sandbox.

**During a pause.** The developer leaves and returns later with another instruction. The session picks up cleanly because conversation history, sandbox state, and outputs are held server-side. Managed Agents is stateful by design, and its sessions are long-running.

**What that storage implies.** The same server-side state is the reason Managed Agents is not currently eligible for Zero Data Retention or for coverage under a HIPAA Business Associate Agreement (BAA). For Zero Data Retention there is an exception: self-hosted Claude Managed Agents under Legacy ZDR.

**After the task ends.** Finishing the work does not clear the transcript, which remains until the developer deletes it. Control stays with the developer, since a session can be deleted through the API whenever they choose.

**The uploaded logs.** These are handled apart from the session. Removing uploaded files is a separate API operation, so full cleanup takes two actions: delete the session, and delete the files. Neither action is tied to a particular time.